Before switching a chemistry-synthesis route planner to a cheaper Claude API configuration, its team plans to rerun the eval once and ship if the score repeats. A pre-registered confirm is the better tool: several fresh runs of the chosen configuration, judged against clauses written in advance, including one on stability across runs. A measured cost search on a frontier-hard eval shows what it catches. The winner scored 11 of 20 at selection, then 11, 6 and 11 on three fresh confirm runs of the identical configuration, and that spread failed the stability clause. A single rerun could have landed on an 11 and hidden the 6. The team should write its stability clause first, run the repeats, and take the headline from the confirm even when a clause fails.